Open work still needs somewhere to go when a Claude for Manufacturing run cannot reach its Open work page because the artifact tools are absent or a call was refused. Three locations are ruled out: the export folder, any shared or synced folder, and any file that a repository commits. The files are placed beside the task in `plant-setup/open-work/`, and the person is told a single time that they survive only as long as that folder does. In Claude Code the blocks go into `CLAUDE.local.md` at the workspace root, which the skill adds to `.gitignore` in a git repository that does not already ignore it.